**I'm browsing the Claude connector directory and some listings say "Auto-connect." I've also heard of something called Enterprise Managed Auth. Are those two separate features?**

They are one feature with two names. Enterprise Managed Auth (EMA) is the name connector developers see, and Claude calls the same thing auto-connect. In the connector directory, a listing that has been marked as supporting EMA carries the label **Auto-connect**.

The label tells you that an organization can connect its users to that connector's MCP server without sending each of them through an OAuth consent screen. An administrator has to set it up first, and then Claude connects the users automatically. The feature is available on Claude Team and Enterprise plans, and Anthropic marks only Verified directory listings as supporting it.